**Q: Leadership asked me whether Inference hooks can screen attachments as well as prompts. If so, can I promise them that nothing slips past?**

It can screen attachments, but you can't make that promise. The feature is called file checks, and it is in beta for Claude Enterprise organizations. When a member makes a covered upload on claude.ai, Anthropic sends the file's details to the AI security server that your organization runs. Your server allows or denies the upload before the file is stored or reaches Claude.

Coverage is partial. File checks apply to some uploads on claude.ai, and they don't reach every Claude product or every way that content gets to Claude. They are not a hard boundary, and a member who sets out to get around the check can do so.